**I grouped our Cowork permission events by tool name expecting to see each connector listed, and got one giant bucket called `mcp_tool`. Did I misconfigure something?**

No, that's the expected value. On the `tool_decision` event in Cowork's OpenTelemetry export (Team and Enterprise plans), `tool_name` records any tool from an MCP server, connectors included, as the literal `mcp_tool`. There is one exception: an MCP tool that replaces a built-in tool such as `Bash` and takes its name is recorded under that name.

So `tool_name` alone can't reliably tell you where a tool comes from. Check `tool_source` for that. It's `"builtin"` for a built-in tool, and either `"mcp"` or `"sdk_host_builtin_mcp"` for a tool from an MCP server.